Two features in a sailing-club app both have Claude run scripts, yet only one adds a charge beyond tokens. The passage planner looks up tide information online before calculating; the handicap scorer only crunches race times typed in by members.

The difference comes from how Claude Platform prices the code execution tool, the sandboxed container where Claude runs Bash commands and manipulates files. The price depends on which other tools are in the same request. If `web_search_20260209` or `web_fetch_20260209`, or a later version of either, is included, code execution calls add nothing, and only standard input and output token costs apply. That covers the passage planner.

The handicap scorer sends neither tool, so its code execution is billed by execution time, which is tracked separately from token usage. A developer checking a feature's cost should look first at the request's tool list and the web tools' version dates.